**`ANTHROPIC_AUTH_TOKEN` versus `ANTHROPIC_API_KEY` in Claude Code**

`ANTHROPIC_AUTH_TOKEN` is an environment variable whose value Claude Code sends as the `Authorization: Bearer` header. It suits traffic routed through an LLM gateway or proxy that authenticates with bearer tokens rather than Anthropic API keys. `ANTHROPIC_API_KEY` is sent differently, as the `X-Api-Key` header, and is meant for direct access to the Anthropic API with a key from the Claude Console. When both are set, `ANTHROPIC_AUTH_TOKEN` ranks higher.